**Q: My understanding is that the circle drawn on recorded screenshots is useful to both the person recording and to Claude, and that I need to tell Claude it isn't real UI. Have I got that right?**

Yes on both points. In Anthropic's article "Best practices for computer and browser use with Claude" (May 13, 2026), the colored circle at the click location in a recorded workflow demonstration has two jobs. Users can check that the recording captured the right element, and during playback Claude can see exactly where the action occurred. Anthropic also says the playback prompt should clarify that the markers are recording artifacts and do not belong to the live UI. This guidance is written for the Claude 4.6 family (Opus 4.6, Sonnet 4.6, Haiku 4.5) and Opus 4.7.